**The "Run my benchmark." prompt**

"Run my benchmark." is the prompt used in lesson 38 of AI Fluency for Scientists (beta), a Claude Academy course in which learners build their own five-task benchmark. It is sent to Claude in a new chat:

```
Run my benchmark.
```

Claude should reply with a table of five items, each marked pass or fail, without asking any questions first.